Claude Fable 5.1 and Claude Mythos 5.1 share the Anthropic guide "Prompting Claude Fable 5.1," which takes Claude Fable 5 as its point of comparison. It lists differences in eight areas: effort levels, finishing long tasks, user-facing progress updates, passing thinking blocks back unchanged, tool-call batching in agent loops, search triggering at low effort, formatting, and writing density. Read it first if you use either model, then move on to the general prompting techniques.